**Claude Code Review** is the name of the check run that Code Review leaves on a GitHub pull request, and its details list the review's findings. Code Review, Claude's pull request review feature for Team and Enterprise plans, also posts those findings as inline comments on the affected lines, ranked by severity, and puts a summary in the review body.